Ines runs the build systems for a small game studio. She wrote a script that sends compiler errors to Claude, and she gets good advice back, but she still opens each file, makes the edit and reruns the build herself. She wants the program to do that work.

What she is missing is tools, and the Claude Agent SDK supplies them. The Agent SDK embeds Claude Code's autonomous agent loop in an application written in Python or TypeScript. With no tools, Claude can only answer in text. Once it has tools, it can read files, run commands, search code and interact with external services. Ines does not have to build the basic set, because the SDK includes the same built-in tools that power Claude Code. Claude requests a tool call, the SDK runs it, and the result goes back to Claude for its next decision.